**We get a flat 15% discount. Do I have to type out new prices for every model in the Claude apps gateway?**

No, a single field covers it. Set `multiplier` in the `pricing` block of `gateway.yaml`:

```yaml
pricing:
  multiplier: 0.85
```

The gateway's spend meter multiplies every metered amount by this value, so `0.85` bills 85% of the price. It applies both to amounts at list price and to amounts from your own `overrides` rows. The field is optional and defaults to `1`. It must be greater than 0 and at most 10, and anything above 1 is a markup. The `pricing` block needs Claude Code v2.1.227 or later on the server, plus an `admin:` block or, from v2.1.268, a `managed:` block with at least one policy.